None of the overall approval levels in Claude Code quite fits Hana, a mobile developer. She likes being asked about most things, but she is tired of approving her test command, and there is one tool she wants blocked. She has been flipping between modes to approximate this.

Permission rules solve it. A permission mode sets the general level of what Claude can do without asking, and permission rules are added on top of a mode to pre-approve or block specific tools. Hana can stay in Manual mode (config value `default`), add an allow rule for the test command, and add a deny rule for the unwanted tool. Deny rules apply even in `bypassPermissions` mode.

Writes to protected paths are handled separately: each permission mode has its own rule for them, so that behavior depends on the mode she picks.